**Naming the geographic setting in the Vertex client**

Kenji is tidying the configuration of an insurance-quote application that calls Claude through the Vertex client of the Anthropic PHP SDK. An old factory class passes `location`, while a colleague's newer branch passes `region`, and the code review has stalled over which one to keep.

The newer branch has the current name. Version 0.52.0 of the PHP SDK, released on 2026-09-28, made the Vertex client accept `region` and deprecated `location`.

The order of the changes matters. Because `region` was first accepted in 0.52.0, Kenji should upgrade the SDK to that version or later before he merges the branch. Then he can replace `location` with `region` wherever the Vertex client is set up. An application that has to stay on a release before 0.52.0 keeps `location` until it can upgrade.